A regional operations lead at a logistics firm uses Claude every day and wants it to answer questions about what her own company has discussed and written down, rather than general knowledge. She asks a colleague whether any product does that inside Claude itself.

Her colleague points her to Zoom Agentic Search. It is an AI enterprise search product, meaning a tool for searching a company's own information, and it is powered by Claude. It appears on the Claude Marketplace, where its tagline reads "Grounded answers from your conversations and enterprise knowledge, right within Claude." The answers are grounded in that they draw on her conversations and her organization's knowledge, and she receives them in Claude, where she already works.